**Results that travel in the response**

Two Claude Messages API features deliver their server-side results inside the API response. One round-trips compaction results statelessly: threshold compaction, set through `context_management`. The other hands back a model's output and keeps nothing on the server once the response is sent: the advisor tool, `advisor`. Each is marked "Yes" for zero data retention, Legacy or Enterprise Frontier Safeguards (beta), and "No" for HIPAA readiness, so HIPAA-enabled organizations must not send protected health information (PHI) through them.